Deciding what to type and what to show comes down to a fixed split. A segment's action and its dialogue, written as quoted speech, are typed, and the action changes with each segment. A wider or closer framing may be typed or delivered through an edited reference for that segment. Everything else is shown: stitching, labels and engravings through the reference images `@Image2` and `@Image3`, and identity, wardrobe, lighting, mood and setting through `@Image1`, with just a "same setting" pin in the text. This is how the QuickDesign skill (anthropics/claude-plugins-community) structures prompts for Seedance 2.0 Reference-to-Video.